**Making the repository version win over a Console edit**

A colleague changed an agent directly in the Claude Console, and you want your file's version restored. By default, `ant apply`, the `ant` CLI command (1.30.0 or later) that syncs Claude API resources with files, protects that edit: it prints `This plan cannot be applied:` with a reason, then exits with `refusing to apply`. Archiving or deleting the resource elsewhere has the same effect. After checking that no other changes worth keeping would be lost, overwrite the edit or create a replacement with `--force`:

```bash
ant apply --force
```